Prompt caching is enabled by default for Claude Code on six deployment options: Claude for Teams/Enterprise, the Anthropic Console, Amazon Bedrock, Claude Platform on AWS, Google Cloud's Agent Platform (formerly Vertex AI) and Microsoft Foundry. The default is the same whether model inference runs through Anthropic directly or through one of those cloud providers.